**When a support agent's tools can skip per-call human approval**

Customer tickets are written by outsiders, so it matters what ticket text could make an agent's tools do. Take a Claude Managed Agents (beta) support agent whose `web_fetch` has `allowed_domains` set to `["help.example.com"]`. Through `write` it can alter files inside the sandbox, and through `web_fetch` it can open pages of that help center, and nothing more. With the reach of both tools this narrow, holding every call for a person with `always_ask` is unnecessary. The fitting policy for each is `auto`, under which the server evaluates the call.